**Acceptance test: signing off a spiffe-helper deployment for Idira SWA and the Claude API**

*Scope.* A workload using the Anthropic Python SDK, with spiffe-helper writing the JWT-SVID (the short-lived identity token from Idira Secure Workload Access) to a file. Workload Identity Federation exchanges that token for an Anthropic access token.

*Preconditions.* The workload can read the `token` file, and these variables are set:

| Variable | Expected value |
| --- | --- |
| `ANTHROPIC_IDENTITY_TOKEN_FILE` | `/run/swa-agent/anthropic/token` |
| `ANTHROPIC_WORKSPACE_ID` | ID of the workspace |
| `ANTHROPIC_SERVICE_ACCOUNT_ID` | ID of the Anthropic service account |
| `ANTHROPIC_ORGANIZATION_ID` | ID of the organization |
| `ANTHROPIC_FEDERATION_RULE_ID` | ID of the federation rule |

*Procedure.* Run the following where the workload itself runs. The constructor is empty because those five variables supply everything it needs.

```python
import anthropic

client = anthropic.Anthropic()

message = client.messages.create(
    model="claude-opus-5-6",
    max_tokens=1024,
    messages=[{"role": "user", "content": "Reply with a short greeting."}],
)
print(next(block.text for block in message.content if block.type == "text"))
```

*Pass criteria.* Both results are required. Claude's reply is printed, and a successful exchange is listed on the **Authentication events** tab of the Claude Console at `platform.claude.com/keys/workload-identity?tab=history`.

*If only the reply appears.* The SDK authenticated with some other credential. Unset `ANTHROPIC_API_KEY` and `ANTHROPIC_AUTH_TOKEN` and repeat the procedure.

*After sign-off.* spiffe-helper replaces the file before the JWT-SVID expires, and the SDK rereads the file each time it needs a new access token. Keep the file readable only by the workload, because any process that reads it can call the Claude API as the workload.